Each quarter, a portfolio coordinator prepares notes on how busy leasing has been and which leases are coming to an end. Her firm runs Yardi Deal Manager, and she wants to check whether its Claude add-on includes anything for reports. The Yardi Deal Manager plugin, which connects Yardi Deal Manager data to Claude so it can be questioned conversationally, has three reporting tools on its Claude marketplace listing:

```
dm_reports_get_activity_report
dm_reports_get_leasing_activity_report
dm_reports_get_leasing_expiry_report
```

By name, `dm_reports_get_leasing_expiry_report` relates to her question about leases ending, and `dm_reports_get_leasing_activity_report` relates to leasing activity. The two activity names are easy to confuse: `dm_reports_get_activity_report` is a separate tool without the word "leasing." All three share the `dm_reports_` prefix and are among the plugin's 14 tools.